Shoppers spend hours with a PC-building advisor that runs on Claude Fable 5.1. Once the app condenses the chat in its own code, the advisor suggests a cooler that was rejected for being too tall and forgets the words "no RGB lighting."

This condensing is client-side compaction, and the recommended summarization prompt for Claude Fable 5.1 names six items to preserve. The first three cover this history:

```text
(1) any difficulties or problems that came up, and how they were handled or resolved; (2) any possibilities, options, or approaches that were raised, tried, or set aside, and why; (3) anything that was asked for, decided, agreed, ruled out, or established as a preference, constraint, or boundary — stated exactly;
```

Item one keeps the clearance problem and its solution. The rejected cooler falls under item two, which asks for the reason along with the option. The lighting preference belongs to item three, which requires exact statement. The remaining three items cover current state, open matters and hard-to-reconstruct details.